An eligibility check has three parts in a measured latency search on a Claude API workload, and it is applied to a configuration (a model, effort and thinking setting) together with the combination of changes that it carries. The pair must clear the quality bar, hold any limit on the second wait (a wait tracked beside the chosen one), and sit within the cost limit per task. Both results of the search are chosen only from configurations that pass all three, so a low number of seconds cannot qualify one by itself.